# Quiz: What Does This Zoom Phone API Request Do?

An HTTP method and a path do not always reveal an operation's purpose. These questions use Zoom Phone API endpoints from the reference file in the Zoom plugin of Anthropic's knowledge-work-plugins repository.

**What does `POST /phone/roles` do?**
It duplicates a phone role, under the operation ID `DuplicatePhoneRole`. GET on the same path lists roles (`ListPhoneRoles`). For one role, `/phone/roles/{roleId}` offers `getRoleInformation` (GET), `UpdatePhoneRole` (PATCH) and `DeletePhoneRole` (DELETE).

**Which numbers does `DELETE /phone/numbers` delete?**
It deletes unassigned phone numbers (`deleteUnassignedPhoneNumbers`). The other operation for unassigned numbers is `updateSiteForUnassignedPhoneNumbers`, which updates a site's unassigned numbers through `PATCH /phone/numbers/sites/{siteId}`.

**Does PATCH or PUT update the provision template of a device?**
PUT does. The request is `PUT /phone/devices/{deviceId}/provision_templates`, and its operation ID is `updateProvisionTemplateToDevice`. PATCH belongs to the device itself, as `PATCH /phone/devices/{deviceId}`.

**Which POST requests under `/phone/devices` trigger an action on desk phones?**
Syncing and rebooting both do. `POST /phone/devices/sync` syncs deskphones (`syncPhoneDevice`) and has no device ID in its path. `POST /phone/devices/{deviceId}/reboot` reboots a desk phone (`rebootPhoneDevice`) and names that phone by ID.

**Where are smartphones listed?**
They are listed at `GET /phone/smartphones` (`ListSmartphones`). The operation belongs to the Phone Devices tag, although its path does not begin with `/phone/devices`.